**Q: First time writing a custom tool with the Python Agent SDK. What does the function need to look like, and can it just return a string?**

In the Claude Agent SDK for Python, a custom tool is a function that Claude can invoke, defined with the `@tool` decorator. The decorator takes three things: a name, a description and an input schema. Rather than a bare string, the function returns a dict with a `content` list:

```python
from claude_agent_sdk import tool

@tool("greet", "Greet a user", {"name": str})
async def greet_user(args):
    return {
        "content": [
            {"type": "text", "text": f"Hello, {args['name']}!"}
        ]
    }
```

Here `"greet"` is the name, `"Greet a user"` is the description, and `{"name": str}` declares one string input. The async function reads that input as `args['name']`. Register the tool with `create_sdk_mcp_server` and use it through `ClaudeSDKClient`.